Exact names matter for hand-built IAM roles in Enterprise Frontier Safeguards (beta) customer-owned storage on Amazon S3. Each name comes from a role ARN shown under **Your own tooling**, in the **Create in AWS** step of the Claude Console's **Connect storage** dialog, and every listed ARN gets one role. The policies come from the CloudFormation template: take each role's permissions and its entire trust policy. For the `transcripts` role, find the permissions in `TranscriptsRolePolicy`, and for the `review` role, in `ReviewRolePolicy`.